**Avoiding generic AI aesthetics in frontend work**

When a user asks for a web component, page or application, the goal can be an interface that is distinctive and production-grade, free of the generic look called "AI slop." One set of custom instructions for Claude targets exactly that request, asking for real working code and exceptional care over aesthetic details and creative choices. That skill is named `frontend-design`, and it appears as example #3 in Anthropic's "How to create Skills: Key steps, limitations, and examples," published November 19, 2025.